**`PROJECT_ROOT` in `run_agent_background()`**

`run_agent_background()` in `bedrock_entrypoint.py` is where the long-horizon coding agent demo (the archived anthropics/riv2025-long-horizon-coding-agent-demo) applied its fix for missing prompts:

```python
# In run_agent_background(), in the env setup block:
env['PROJECT_ROOT'] = '/app'
```

With this in the subprocess environment, `claude_code.py` finds prompts in the Docker image whether or not the target repo contains them. LEARNINGS.md says a root fix is still needed: the default in `os.environ.get('PROJECT_ROOT', os.getcwd())` should fall back to `/app` rather than the working directory, or `bedrock_entrypoint.py` should always set `PROJECT_ROOT` explicitly.